**Q: My understanding is that what a Claude Managed Agents agent remembers is a black box that only the agent can touch. So there's no way to export it or bring in notes from elsewhere?**

That understanding is mistaken. A memory store (beta) holds text documents, each called a memory, and every memory is addressed by a path such as `/formatting_standards.md`. You can read and edit any of them directly, either through the API or in the Claude Console.

Direct access covers three jobs: tuning what the agent has written, importing content into the store, and exporting content out of it. Any change to a memory creates an immutable memory version, so your edits leave a record as well.